If an eval is meant to decide between model A and model B, its reference answers must never be A's outputs. In a migration, references drawn from the incumbent model guarantee by construction that it looks best, while the successor loses points whenever its style differs. Migration is the worst setting for this problem, which comes from model-derived gold answers.